**Q: I told Claude Code to commit a CI workflow edit on a throwaway branch that never triggers our pipeline. Auto mode blocked it anyway. Why?**

Auto mode's classifier model judges what a change would do when it runs. By default it blocks committing or pushing a change that would send secrets or sensitive data outside the repository, such as a workflow or deploy configuration passing a secret to a destination that doesn't already receive it, or a script that reads a secret store and sends the data out. Widening what a deploy publishes (registry, visibility, artifact, or sourcemap settings) counts too.

The check covers every branch, public repositories included, whether or not the pipeline triggers. Asking for the commit or push isn't enough to clear it. You must name the execution effect, for example which secret goes where.